# How to: turn a repeated prompt into a custom slash command, as introduced in Claude Code 0.2.31

Slash commands are the commands that start with `/` inside a Claude Code session. Version 0.2.31 (April 2, 2025) let users define their own: a Markdown file in a `.claude/commands/` directory appeared as a custom slash command that inserted a prompt into the conversation. The steps below follow the feature as that release described it.

**Step 1. Confirm the version.** Custom commands required 0.2.31 or a later build.

```
claude --version
```

**Step 2. Write the prompt as a Markdown file in the commands directory.** This example uses the path `.claude/commands/explain-tests.md`, with the following content:

```markdown
Explain what the tests in this project cover, and list the parts that have no tests.
```

**Step 3. Use the command in a session.** The file appeared as a slash command, and using it inserted the prompt, which spared the user from retyping the same request.

**Step 4. Find commands with fuzzy matching.** Fuzzy matching compares typed text with command names approximately instead of exactly. Claude Code already had it for slash commands by then: both 0.2.21 and 0.2.26, each dated April 2, 2025, listed it among their changes.

**Step 5. Check what else had changed.** Users on 0.2.37 (April 2, 2025) or later had a built-in command for viewing release notes at any time:

```
/release-notes
```

That command was newer than custom commands, so a 0.2.31 installation could run its own Markdown-based commands but did not yet offer `/release-notes`.